A front-end lead at a travel booking company wants type checking across a large JavaScript codebase. She is wondering whether she needs a formal migration process with planning gates and a second copy of the code.

She mostly does not, according to the README of the Claude Code Migration Kit, Anthropic's starter kit for large-scale language migrations with Claude Code (GitHub repository anthropics/code-migration-kit-with-claude-code). The README calls JavaScript→TypeScript the most common migration by volume and says of it that "you mostly don't need any of this."

The reason is that TypeScript is a superset of JavaScript. Her team can adopt it incrementally, file by file, with no parallel codebase. The kit is meant for a different case, the total move, where every file must cross to the new language and the old language ends up deleted.